`slack_workspace` is one of the source levels in the Anthropic Terraform provider's `anthropic_beta_claude_tag_slack_workspaces` data source, where a source level is the settings level that a workspace's value in `settings` comes from. It appears under `items.sources.instructions`, `items.sources.model` and `items.sources.reply_mode`. In each place it contains a single read-only string, `slack_workspace_id`, holding the workspace's identifier, which begins with `slws_`.